When checking which client features and utilities are current in the Model Context Protocol (MCP) specification 2026-07-28, start with what remains. Clients provide elicitation, and the cross-cutting utilities include argument completion and pagination. Three items from these two components are marked deprecated in that version: on the client side, sampling and root directory lists, and among the utilities, logging.